**Our client sends the fine-grained tool streaming beta header on every call, and we force tools by name with `tool_choice`. Can we keep both when we add browser use?**

Neither works with it. The Claude API answers with `invalid_request_error` when a request that uses the browser use toolset (`browser_toolset_20260801`) does any of the following:

- It sends the `fine-grained-tool-streaming-2025-05-14` beta header.
- It sets a `tool_choice` of type `tool` that names `browser` or one of the toolset's member tools, such as `navigate`.
- It contains a second browser toolset entry, or a different tool named `browser`.

Drop the header from these requests; when you stream, each member's `input` arrives as one complete `input_json_delta`. If you already have a tool of your own called `browser`, rename or remove it, and declare the toolset only once.